**Q: Before I add Black Diamond to Claude, which tools does the plugin expose? I'd like the exact names.**

The Claude marketplace listing for Black Diamond, a plugin offering client, portfolio, and performance data for advisors, shows six tools:

```
blackdiamond_ask_data_warehouse
blackdiamond_get_navigation_links
blackdiamond_get_user_context
blackdiamond_invoke_tool
blackdiamond_search_help_documentation
blackdiamond_search_tools
```

All six names start with the `blackdiamond_` prefix. Two of them begin with `blackdiamond_get_`, namely `blackdiamond_get_navigation_links` and `blackdiamond_get_user_context`. Another two begin with `blackdiamond_search_`: `blackdiamond_search_help_documentation` and `blackdiamond_search_tools`. The remaining pair in the Black Diamond plugin's list are `blackdiamond_ask_data_warehouse` and `blackdiamond_invoke_tool`.